The ticket-deflector skill belongs to Anthropic's Small Business plugin, which lives in the GitHub repository anthropics/knowledge-work-plugins. Among the skill's reference files is a worked example at `reference/examples/respond-refund-request.md`, built on made-up sample data. In it, a customer writes that a product arrived damaged and asks for a full refund. The business owner forwards that email and gives the instruction "answer this customer."